**Code walkthrough: a Python helper that builds a cache keep-alive for Claude Fable 5.2**

A keep-alive is a request whose only job is to read a prompt cache entry so that its timer restarts. On Claude Fable 5.2, Claude Fable 5.1 and their Mythos counterparts, the pattern is to keep the default 5-minute TTL (the entry's lifetime) and, during idle time, repeat the previous request shortly before the entry would lapse. This helper derives that request from the parameters last passed to `messages.create()` in the Python SDK.

```python
def build_keep_alive(previous: dict, in_batch: bool):
    uses_format = "format" in previous.get("output_config", {})
    if uses_format or in_batch:
        return None  # use {"type": "ephemeral", "ttl": "1h"} instead
    return {**previous, "max_tokens": 0, "stream": False}
```

**The early return.** `max_tokens: 0` shares its list of rejected combinations with cache pre-warming. Structured outputs (`output_config.format`) and Message Batches are on that list, and such requests cannot be reshaped to avoid the conflict. The helper declines them, and they should be cached with the 1-hour TTL.

**The `stream` override.** `stream: true` is the third conflict that can occur on these models, and it is the one that can be fixed. Because streaming is a transport option that sits outside the cached prefix, an application that streams every real turn can send this single request unstreamed at no cost.

**The checks that are absent.** The helper does not look for forced `tool_choice` or `thinking.type: "enabled"`. Both already return 400 on these models, so a previous request that succeeded cannot contain them.

**What stays untouched.** `tools`, `system` and `messages` are copied unchanged. Caching matches the exact bytes of the rendered prefix, and an edit there would miss the entry.